# Timeline: How Anthropic's legal offering for Claude grew

Anthropic's article "Claude for the legal industry" describes a sequence of releases aimed at lawyers.

**First step: one legal plugin.** Earlier in the year of the article, Anthropic released its first legal plugin.

**The months that followed: heavy use.** By Anthropic's account, legal professionals became the most engaged Claude Cowork users of any knowledge-work function during this period. The company presented its next release as building on that with a much larger set of tools.

**The announcement: connectors, plugins and partnerships.** The article introduced three things together:

- 20+ new MCP connectors, which link Claude to software the legal industry already relies on;
- 12 new plugins tailored to specific legal work and practice areas;
- partnerships with the Free Law Project, the Justice Technology Association and others working to put legal help within reach of people who can't currently access it.

Anthropic explained the release in terms of three building blocks. MCP connectors bring the documents, communications and records tied to specific matters into Claude. Practice-area plugins package the tasks that lawyers run most often. The third block follows from how the first two are made: both are built on open protocols, so firms and in-house teams can customize Claude to match the way they actually practice.

**A later update: artifacts.** A note added at the top of the article reads: "Update: Claude for Legal now includes ready-to-use artifacts for legal work."